**One GitHub token covers both of our codebases. When a Claude Managed Agents session mounts the two, can I set the token once for the whole list?**

The token is written per entry. In the Anthropic PHP SDK, the `resources` array for `$client->beta->sessions->create` can hold several `github_repository` entries, which suits a task that spans more than one codebase. Each entry has its own `url`, `mount_path` and `authorization_token`. The entries may share a token value, so repeat yours in both:

```php
$resources = [
    [
        'type' => 'github_repository',
        'url' => 'https://github.com/org/frontend',
        'mount_path' => '/workspace/frontend',
        'authorization_token' => 'ghp_your_github_token',
    ],
    [
        'type' => 'github_repository',
        'url' => 'https://github.com/org/backend',
        'mount_path' => '/workspace/backend',
        'authorization_token' => 'ghp_your_github_token',
    ],
];
```

That session sees the frontend code at `/workspace/frontend` and the backend code at `/workspace/backend`.